**Editing a vendor's plugin in claude-for-legal**

Altering what a vendor wrote in `claude-for-legal` calls for asking that vendor first, since the vendor builds and maintains the plugin. Tidying whitespace or formatting is generally acceptable, and the reason is how the vendor works: its updates arrive as pull requests, not as a mirror of a fork. This rule covers the vendor-maintained plugins, such as CoCounsel, that the repository keeps under `external_plugins/`.